After a burst pipe damages a warehouse, the company's in-house lawyer has to tell the insurer what happened, and he expects more letters to follow.

The command `/legal-response insurance` addresses this correspondence. It comes from the legal-response skill of the Legal Productivity Plugin in Anthropic's knowledge-work-plugins repository, which drafts replies from configured templates. The skill covers three kinds of insurance notification: the initial claim notification, supplemental information, and the reservation of rights response.

His first letter is an initial claim notification. Templates in this category should give the policy number and coverage period, a description of the matter or incident, a timeline of events, and the requested coverage confirmation. Further details sent later would fall under supplemental information. The skill assists with legal workflows but does not provide legal advice, and generated responses should be reviewed by qualified legal professionals before being sent.